An editor at a fitness-coaching app trimmed the long briefing that accompanies each workout request, and the developer wants to report how many tokens the edit saved. He looked for a way to hand the Claude API both texts and get back the difference.

The `count_tokens` endpoint (`POST /v1/messages/count_tokens`) is stateless: it keeps nothing from one request to the next, so a second call cannot be compared with the first on the server. The method is to count each version in its own request and subtract. In the Anthropic Python SDK:

```python
from anthropic import Anthropic

client = Anthropic()

def count(text: str) -> int:
    return client.messages.count_tokens(
        model="claude-opus-5-6",
        messages=[{"role": "user", "content": text}],
    ).input_tokens

print(count(trimmed) - count(original))
```

A negative result means the trimmed briefing is smaller. Both calls use the model ID intended for inference, since counts are model-specific.